Finding every place where a codebase calls Claude Opus 4.5 on the Claude API means searching for two strings, because the model can be named in a long form or a short form. The long form ends in eight digits and is the model ID, `claude-opus-4-5-20251101`. The short form drops those digits and is the alias, `claude-opus-4-5`. Such a search matters ahead of January 22, 2027, when this deprecated model retires.